**Listeners (email-agent demo)**

A listener, in the email-agent demo of Anthropic's claude-agent-sdk-demos repository, is an event-driven script. It monitors for a specific event, such as an incoming email, and executes custom logic when its conditions are met. Each one is a TypeScript file that exports a configuration, which names the event to watch, and a handler function, which holds the logic to run when that event occurs.